In the `matter-briefing` skill of the litigation-legal plugin (Anthropic's claude-for-legal repository), the template section "What's changed recently" shows the last 3-5 entries from `history.md`, the matter's event log, with the most recent first. If the history is thin, the briefing says so. The "Exposure" section reports the range and any change since intake. For a matter that is reserved, it adds the current reserve and whether recalibration is overdue.